**Only output length affects Claude's speed, right? The prompt can be as long as I like?**

Both sides count. Claude has to process the tokens in your input prompt and generate the tokens in its output, and the fewer there are in total, the faster the response. Tokens are the units in which language models count text.

To lower latency on the Claude API, minimize the tokens in the prompt and in the expected output, while still maintaining high performance on the task. Write clear, concise instructions, and ask Claude directly for shorter answers. No single setting is right for every case, so finding the balance among prompt clarity, output quality and token count might take some experimentation.